`Tool::for_type::<GetWeather>("get_weather")` carries two pieces of information in the Anthropic Rust SDK (beta). The type parameter, `GetWeather`, is the Rust type of the tool's input, and the string argument is the tool's name. Chaining `.description()` sets the tool's description. The finished tool reaches the Claude API request through `.add_tool(tool)` on `MessageCreateParams::builder()`.

```rust
let tool = Tool::for_type::<GetWeather>("get_weather").description("Get the weather in a city");
let mut params = MessageCreateParams::builder()
    .model(Model::ClaudeOpus5_6)
    .max_tokens(1024)
    .add_tool(tool)
    .messages([question])
    .build();
```